**Our developers use in-app Google sign-in, and Collector authentication is set to Reuse the inference credential. I assumed the collector would get their Google token, but the data shows up with no token. Is something broken?**

That's the intended behavior. With in-app Google sign-in, Claude Code doesn't reuse the Google token, so the OpenTelemetry collector receives no token even though **Collector authentication** in the Enterprise Admin Console is **Reuse the inference credential**.

To send a credential, set an **OTLP headers helper script** in the console and install it on each computer. The script's headers go with the telemetry from every session that sends to the collector. It runs only on a computer that accepts your organization's commands.